**When I send a Claude Code task to the background, is it just a child of my terminal, like a shell job started with `&`?**

It isn't. Claude Code's background agents run outside the terminal that dispatched them. They are hosted by a supervisor process, one per user, which starts on demand and outlives your shell.

That supervisor hosts all background sessions, whichever way you created them: through `claude agents`, with the `--bg` flag, or with `/background`. The arrangement matters on enterprise networks, because it changes how proxy, CA certificate, and mTLS (client certificate) configuration reaches those sessions. You can't assume that what you exported in the dispatching terminal applies to them.